An unused IPv4 address in the cluster's Service range is the first thing that a self-hosted Claude Managed Agents server on Kubernetes needs in order to use the `cma-egress` proxy; the `CLUSTER-IP` column of `kubectl get svc -A` shows addresses in that range. Write the address with port 3128, for example `34.118.224.53:3128`, into `egressGateway.proxyAddress` in `cma-server-values.yaml`. In that file, also set `egressGateway.enabled: true` and list permitted hosts in `server.config.egress.allowed_hostnames`. This command completes the server's side:

```bash
helm upgrade cma-server kubernetes/server/chart --namespace cma-server -f cma-server-values.yaml --wait
```